Imagine a report that takes far longer than 4 minutes to build, requested by code that Claude wrote. A running result isn't accepted for that call in the Claude Messages API, and the code waits only about 4 minutes. The application therefore sends one final result in time, saying that the report is still being built. A later tool call, for example to a status tool, can deliver the output to Claude. Had the report finished within the wait, one final result at completion would do. These rules apply to calls made through programmatic tool calling.